Microsoft Foundry hosted on Azure lists a single model for extended thinking through the Messages API: Claude Haiku 4.5, at available status. Extended thinking is the legacy setting that hands Claude a reasoning token budget with `thinking.type: "enabled"` and `budget_tokens`. Claude Opus 4.5 is listed for the feature on Foundry only under the hosted-on-Anthropic option, where it is available alongside Claude Haiku 4.5 and where Claude Opus 4.6 and Claude Sonnet 4.6 are deprecated.